**Reference: tool families in the incident.io connector for Claude**

The Claude marketplace listing for the incident.io connector names its tools individually. Most names begin with a prefix for the kind of object involved, which makes it possible to compare them by family.

| Family | Count | Tools listed |
|---|---|---|
| Escalations | 6 | `escalation_list`, `escalation_show`, `escalation_respond`, `escalation_stats`, `escalation_path_list`, `escalation_path_show` |
| Alerts | 4 | `alert_list`, `alert_show`, `alert_source_list`, `alert_stats` |
| Follow-ups | 4 | `follow_up_create`, `follow_up_list`, `follow_up_stats`, `follow_up_update` |
| Catalog | 3 | `catalog_entry_list`, `catalog_entry_show`, `catalog_type_list` |
| Questions | 3 | `ask`, `ask_incident`, `ask_telemetry` |
| Incidents | 2 | `incident_create`, `incident_list` |
| Other | 2 | `analysis_start`, `feedback` |

Escalations form the largest family, and two of its six tools concern escalation paths. Alerts and follow-ups each have four tools, while incidents have two.

Several naming patterns repeat across families. Three families include a tool ending in `_stats`: alerts, escalations and follow-ups. Two tools end in `_create`, namely `incident_create` and `follow_up_create`. The suffix `_update` appears on `follow_up_update`, and `_respond` appears on `escalation_respond`. Every catalog tool ends in either `_list` or `_show`.

The question tools follow a different pattern. Their names start with `ask`, used alone or followed by a subject, as in `ask_incident` and `ask_telemetry`. Neither `analysis_start` nor `feedback` shares a prefix with any other listed tool.